**Q: Asset turnover and leverage formulas in the comps-analysis skill?**

Anthropic's financial-services repository includes the comps-analysis skill, which teaches Claude to build comparable company analyses, and its list of common ratios defines both:

```excel
Asset Turnover = Revenue / Total Assets
Debt/Equity = Total Debt / Shareholders' Equity
```

Asset Turnover is revenue divided by total assets. Debt/Equity is total debt divided by shareholders' equity. Each shares a denominator with one of the skill's return ratios: ROA (return on assets) also divides by total assets, and ROE (return on equity) also divides by shareholders' equity. The skill lists Asset Turnover among its optional additions for manufacturing companies.